Moving files to and from the Claude Files API in C# involves one awaited method per direction. Going up, the input is a `FileUploadParams` and the output is a `FileMetadata`; importing `Anthropic.Models.Files` brings in the Files API types. Coming down, the input is a string holding the file ID and the output is an `HttpResponse`. In Anthropic C# SDK 12.41.0 or later, with no beta header, these methods are `client.Files.Upload` and `client.Files.Download`.

```csharp
var parameters = new FileUploadParams { File = File.OpenRead("guide.pdf") };
FileMetadata guide = await client.Files.Upload(parameters);

string fileId = "file_011CNha8iCJcU1wXNR6q4V8w";
using var response = await client.Files.Download(fileId);
```